A sales engineer has recorded a 10-minute product demo, but the prospect has asked for something short enough to watch between meetings. The recording also has long pauses and plenty of "um."

If the demo is in Tella, the video recording and sharing tool, the Tella connector for Claude handles this through plain requests. Tella's listing in the Claude marketplace gives four examples of what she can ask Claude to do: trim a clip, cut a section by quoting the transcript, remove silences and filler words, or tighten a 10-minute recording into a 2-minute cut. The last one matches her situation. She can ask Claude to bring the 10-minute demo down to 2 minutes, and she can also ask for the silences and filler words to be removed.